LZ Virtual Mail, the Claude Marketplace listing for LegalZoom Virtual Mail, names a set of tools for retrieving digitized postal mail items. They include `list_mail_items`, `get_mail_item`, `get_mail_item_text`, `get_mail_item_pdf_url`, `get_mail_item_envelope_image_url` and `get_mail_item_history`. The listing says users can find mail and read or summarize scanned documents in Claude, and it requires a LegalZoom Virtual Mail account.